Enterprise Frontier Safeguards (EFS) Transcripts, the readable copies of prompts and responses, show three kinds of content: Claude's responses, tool calls with their results, and user messages. Text that the platform adds to them is shown as well. When a customer holds their own EFS bucket, the customer's team can read these Transcripts.